**We're moving our self-hosted Claude Managed Agents server from the Claude API to Amazon Bedrock. Our retention settings with Anthropic carry over, I assume?**

The governing terms change with the provider. For model calls to Amazon Bedrock, your organization's agreement with that cloud provider applies, including its data retention terms. Claude Models on Google Cloud (Google managed) works the same way, under your agreement with that provider.

If the server sends its calls through a model gateway instead, the terms depend on whichever provider the gateway forwards them to. A gateway that sends calls to Bedrock puts them under your agreement for Bedrock. Whichever route you take, some models have their own data retention requirement, and it applies wherever those models are offered.